Correcting a single date in a museum's catalog file caused a Claude Opus 4.6 agent to launch two subagents, the helper agents it can delegate to. The developer still wants delegation when whole collections need separate processing. Claude Opus 4.6 leans strongly toward subagents, and Anthropic's remedy for excessive use is to state the dividing line in the prompt:

```text
Use subagents when tasks can run in parallel, require isolated context, or involve
independent workstreams that don't need to share state. For simple tasks, sequential
operations, single-file edits, or tasks where you need to maintain context across steps,
work directly rather than delegating.
```

By that rule, the date correction is a single-file edit and Claude should do it itself. So is relabeling an exhibit in steps that build on one another, since context must carry through. Processing the ceramics and textiles collections, which share no state, is suitable for subagents.